The firm-associate path of the `/cold-start-interview` skill, in Anthropic's claude-for-legal litigation-legal plugin, runs for two roles: `firm-associate` and `solo`. Solo users enter it after finishing Section S3, the office management and landscape part of their own path. The skill's reason is that solo practitioners write briefs, build chronologies and prep depositions as firm associates do, so the case-theory and seed-brief work (a seed brief being a prior brief shared as a style example) applies to them.